**Q: A site seems off limits to web fetch in my Claude Managed Agents session. Which settings could be involved?**

Check four places. The first two are `allowed_domains` and `blocked_domains`, which restrict web search and web fetch. They have rules of their own and can produce validation errors, so see whether your configuration raised one. The third is `allowed_hosts`, which also applies within a session. The fourth sits outside your code: your organization's Console web settings apply in a session too. If the two domain lists look fine, move on to `allowed_hosts` and ask whoever manages the organization's Console what the web settings say.